Priya has written a small Python MCP server that looks up warehouse stock levels, and she wants to know whether its tools work. The chat application that will eventually call the server isn't built yet, so she has been considering a throwaway client just to send it requests.

She doesn't need to write one. The Python MCP SDK includes a built-in inspector, the MCP Inspector, which runs in the browser and lets a developer debug and test an MCP server in real time without connecting it to a full application. With her Python environment activated, she runs:

```bash
mcp dev mcp_server.py
```

She then opens the local URL that the command gives her and tests the stock tools directly. The command now starts version 2 of the inspector, which needs Node.js 22.19 or later.